**Q: We already send `mid-conversation-tool-changes-2026-07-01`. If we adopt inline tool definitions on the Claude API, do we send both headers?**

No, `inline-tools-2026-09-15` is enough. That beta header enables tool changes by value, where a `tool_addition` block in a `role: "system"` message carries the whole definition. It also covers changes by reference, such as showing a tool already declared in `tools`. So `mid-conversation-tool-changes-2026-07-01` doesn't have to accompany it.

Your placement logic can stay as it is, since the rules for where a tool change may appear are the same under both betas. That includes the restriction that a tool change cannot come directly after a paused assistant turn.